**So once Versine is added, Claude can just pay someone from my account when I tell it to in chat?**

No. With the Versine plugin, Claude can check your balance and recent activity, find a contact, and draft a payment or a request. Telling Claude to pay someone gets you a draft, and a further step is needed before money moves.

According to Versine's listing on the Claude marketplace, nothing leaves your account until you review it and approve it with your passkey in the Versine app. If you ask Claude to settle a dinner bill with a friend, Claude can look up the friend and prepare the payment, and you then review and approve it in the Versine app.